Section 10.1.3 of the FDA protocol template in Anthropic's clinical-trial-protocol skill suggests several discussions about how participant information may leave a study. Authors can cover the circumstances in which data or samples will be shared with other researchers, any plans to publish participants' family pedigrees together with measures to minimize the chance of identifying specific families, and situations in which personally identifiable information will be released to third parties. It also suggests discussing additional features that protect confidentiality, such as a certificate of confidentiality.